**`AddSource` takes the place of a tracer-provider option (Anthropic C# SDK)**

`AddSource` is the OpenTelemetry builder method that subscribes a tracer provider, the object that collects spans, to a named source. With the Anthropic C# SDK, this subscription is what routes SDK spans, because the SDK has no option for passing a tracer provider to `AnthropicClient`. Every tracer provider that adds `com.anthropic.sdk.csharp*` receives the spans.

```csharp
using var tracerProvider = Sdk.CreateTracerProviderBuilder()
    .AddSource("com.anthropic.sdk.csharp*")
    .AddConsoleExporter()
    .Build();

AnthropicClient client = new();   // no provider argument
```